**The segment prompt skeleton in QuickDesign's UGC pipeline**

The standard skeleton is the prompt layout that the QuickDesign UGC video pipeline (quickdesign plugin) uses for Seedance 2.0 reference-to-video segments. It refers to the person through the `@Image1` reference label rather than a verbatim identity description:

```
@Image1 in the same exact setting throughout.
<one-sentence action/state for this segment>.
He/She/The person says: "<verbatim quoted speech>".
No music score. No subtitles or on-screen text.
Vertical 9:16 format.
```

The "in the same exact setting throughout" pin handles location continuity. The suppression lines stay minimal, and the prompt does not enumerate wanted ambient sounds.